Whose rates apply when a customer pays for Claude API calls made inside another company's product? The customer's do. Any request that the product's developer has marked as customer-paid is charged by Anthropic to the customer's Claude organization, and the developer's organization isn't charged for it. This is how the Linked billing beta works, and the charging of customers is described in the Linked Billing Beta Terms.